A writer preparing an internal newsletter for an engineering services company plans to recommend a recorded talk. He wants to introduce the main speaker accurately and needs to know who this person is and how he relates to the tool under discussion.

The talk is Anthropic's on-demand webinar "Claude Code for Service Delivery," and the speaker is Boris Cherny. His title on the webinar page is Head of Claude Code at Anthropic. The same page describes him in two further ways. Its invitation calls him "the inventor of Claude Code," and its note about the Q&A time calls him "the founder of Claude Code."

The writer can therefore give Cherny's title directly and attribute both descriptions, inventor and founder, to Anthropic's page for the webinar.